**`--base-url`, and where it does not apply**

`--base-url` overrides the API base URL for a command of `ant`, the Claude API's command-line tool.

```bash
ant models list --base-url "$BASE_URL"
```

Claude Models on Google Cloud (Anthropic managed) is configured differently. There, four dedicated flags are used instead of `--base-url` and `--workspace-id`: `--google-cloud-project`, `--google-cloud-workspace-id`, `--google-cloud-location` and `--google-cloud-base-url`.